Decision owners in a Claude Enterprise rollout are the people responsible for each of the five decisions: Structure & Identity, Access, Governance, Spend and Visibility. One person may hold several of them, or each may go to someone different; company size and rollout strategy determine which. Job titles are a poor guide for picking owners, because titles vary too much between companies. The better test is what the person is accountable for and what they can commit.